**Three misconceptions about prompting Claude Opus 5.6**

*"When the agent stops, it must have found a real danger."* Sometimes it has not. In agentic tasks, Claude Opus 5.6 can err toward caution, halting over a trivial side effect or abandoning work because it took a warning from another agent as a rule.

*"Asking for faster commands means fewer tests get run."* The slow-command reminder, a system message that a Claude API application sends after a long-running command, says otherwise:

```text
One of your commands was slow. From now on, make slow commands finish sooner. Still run every test and check you normally would, just as often, including the slow ones. Split slow commands, such as test suites, into parts that don't depend on each other and run them at the same time in one tool call. When you write a script to check or measure something, make it finish in about a minute, unless you need a longer run to get a reliable answer. Don't save time in a way that could overload the computer, damage the user's project, or make the results less reliable. Before deleting something you didn't create, look at what it contains, and ask first if it holds anything the user didn't mention. Still ask for authorization when you normally would, and keep working if the user asked you to.
```

The text seeks speed through parallel runs and shorter scripts while keeping coverage and safeguards in place.

*"Getting more detail means setting a higher word count."* Claude Opus 5.6 writes more tightly than Claude Opus 5.5, and is occasionally too terse for work like legal review. The system prompt addition for this case does the reverse of setting a count: it tells the model to adopt no word, page or item target. Points stay tight but none are dropped, because the reader treats the work as the complete record and won't go back to the sources. Any summary stays brief, and the body takes whatever length the material requires.